**Briefing: less obvious signals in Brand Voice discovery**

*Subject:* the discover-brand skill in Tribe AI's Brand Voice plugin for Claude Cowork, which searches a company's platforms for brand material.

*Point:* the skill draws conclusions from places where no standalone brand guide exists. Three cases illustrate this.

**Sales behavior in Gong.** Among Gong's sales call transcripts, the skill concentrates on successful calls, on the grounds that they represent brand voice that works. It contrasts the way top performers talk with the way average performers talk, and it looks for opening lines and closing patterns that stay consistent. Objection handling is noted for a specific reason: the language used there reveals brand positioning under pressure.

**Text inside Figma files.** Design systems in Figma, according to the skill, often include writing guidelines next to their visual specs. The places to check are file descriptions and comments, which can give brand context, and any "voice and tone" section in the design system documentation. Descriptions of brand personality found in design files reveal voice attributes.

**Empty searches.** Zero results from a platform prompt follow-up work. Claude is told to try broader queries, with "marketing" and "sales" as the suggested terms, and to check whether the platform is actually connected and authenticated. The gap also belongs in the discovery report. In the skill's words, "the absence of content on a platform is itself useful information."